`bundle_credential_id` is the response field that holds the ID of a Claude Tag Bundle credential you just deleted with the Claude Tag API (beta, Claude Enterprise organizations only). Its name differs in some SDKs: Java uses `bundleCredentialId`, PHP uses `bundleCredentialID`, and C# and Go use `BundleCredentialID`. Python reads it like this:

```python
deleted = client.beta.organization.claude_tag.bundles.credentials.delete(
    "apc_01SvpyRQK3nN6eH9uhRA7n1q",
    bundle_id="capp_011CZkZjLP1cWxj5EtMmdgbq",
)

print(deleted.bundle_credential_id)
```